**Company-Wide Deployment of Zoom Apps: An Overview of the Zoom Plugin's Guide**

The Zoom plugin is a Claude plugin for planning, building and debugging Zoom integrations. It lives under `partner-built/zoom-plugin` in Anthropic's knowledge-work-plugins repository on GitHub. Among its use-case guides is one titled "Enterprise App Deployment (Account-Wide Install / Approval)", which deals with getting an app into the hands of people across an organization.

Three questions that come up often in forums motivate the guide:

- "How do I deploy an app to an entire company?"
- "How do I allow other users to use my app?"
- "Why can only the admin use it?"

To handle them, the guide names two skills in a set order. The first is zoom-general, whose purpose here is understanding how deployment and approval work in the Zoom Marketplace. The second, zoom-rest-api, is marked optional and serves to automate admin tasks where that automation is supported.

Before any fix is attempted, the guide asks that two things be settled. One is the kind of app, which is either an internal app for a single account or a public Marketplace app. The other is what the customer wants from the rollout, and three possibilities are listed: admin pre-approval followed by user install, account-level installation, or installs restricted to specific users or groups.